An astronomy club's chat bot runs a small pattern matcher over every message to guess whether Claude ought to open a link. The rule list keeps growing and still guesses wrong.

With the web fetch tool on the Claude API, that judgment moves to the model. Once a `web_fetch` tool is in the request's `tools`, `claude-opus-5-6` determines when to fetch from the prompt and the URLs available. The API retrieves the content, and Claude analyzes it and replies, with citations as an option.

```python
tools=[{"type": "web_fetch_20260318", "name": "web_fetch"}]
```

With this Python SDK entry, a message such as "Summarize this observing report" followed by a link triggers a fetch. A general-knowledge question that references no specific page, such as why planets appear to move backward, is answered directly.